# Case study: a shared laptop, a bearer token and the `ant` CLI on Amazon Bedrock

An analyst was given an Amazon Bedrock bearer token instead of AWS credentials. That arrangement exists for teams, often in corporate environments, that need Claude on Bedrock without looking after credentials, IAM roles or account-level permissions. The token can be handed to an Anthropic SDK client in code or stored in `AWS_BEARER_TOKEN_BEDROCK`. She chose the variable, which `ant` reads, and ran this after confirming that she met the data retention requirement for Claude Opus 5.6, a Covered Model:

```bash
export AWS_BEARER_TOKEN_BEDROCK="your-bearer-token"
export ANTHROPIC_BEDROCK_REGION=us-west-2
ant messages create --model us.anthropic.claude-opus-5-6 \
  --max-tokens 1024 --message '{role: user, content: "Hello!"}'
```

**First obstacle: routing.** Those two variables are meant to send the call to Bedrock with the token rather than the default AWS credential chain. A colleague, however, had left `ANTHROPIC_API_KEY` in the shell. That variable takes precedence over the region and can send a request elsewhere. The same holds for `ANTHROPIC_AUTH_TOKEN`, an `ant` profile chosen with `--profile` or `ANTHROPIC_PROFILE`, Workload Identity Federation variables and settings for other cloud platforms. She unset the key, ran `ant auth status` with the same region, and checked that the `Bedrock` row showed `(active)`.

**Second obstacle: a beta.** She then planned to try a beta by adding a header. On the `bedrock-runtime` endpoint, both `ant` and the Anthropic SDK call the InvokeModel API, which looks for beta names in the body's `anthropic_beta` array and not in a header. For her later Python script, listing the names in `betas=[...]` on `client.beta.messages.create` was enough, because the Python SDK writes them into the body.